A staffing manager at a travel company hears that the refunds specialist in their agent system is now called as a tool by the main agent. She asks whether the engineer who looks after it can be moved to other work.

The change does not remove that upkeep. Step 4 of the skill in Anthropic's single-agent-loop-kit lists this under "What this does not fix": "The subagent still has its own prompt, its own owner and its own evals." Turning a subagent into a tool changes only how it is reached. The main agent calls it, receives a structured result and stays in charge of the conversation, while the subagent keeps its own context and needs no rewrite. The step says to record this remaining limit in `PLAN.md` so that it is revisited.